A 10-minute interview replacing a one-to-three-week workflow is the headline result in Anthropic's case study of a content startup built on Claude. From that short session come long-form pieces plus content written natively for several channels. The case study reports the change as a 90%+ reduction in content production time, and the startup's CEO and co-founder, Raoul Plickat, estimated it at well over 90 percent. The company in question is Pressmaster.